**Glossary for Anthropic's Optiver case study**

These terms appear in the account of how Optiver, a trading firm, uses Claude and Claude Code.

**Exchange connection.** The link that Optiver's systems need before they can trade on an exchange. Connections differ because each exchange has its own version of the protocols carrying orders and prices.

**Session-management component.** A part that every exchange connection needs. It handles four things: login, heartbeats, message sequencing and error recovery.

**Model gateway.** The route by which Optiver's engineers reach Claude. It keeps access inside infrastructure that the firm already governs.

**Fixed evaluation suite.** The check that every new model goes through at Optiver before any work is moved onto it.

**Agent Workbench.** Optiver's internal AI platform. Its skills were used in September, when the team worked on more complex connectivity components using Claude Code with Claude Fable 5, Fable 5.1 and Opus 5.5.

**AI champions.** People at Optiver who help colleagues find uses for AI and build skills. The firm has given every employee access to agentic AI tools, including Claude.

**Tech 2030.** An internal Optiver strategy headed by CTO Lance Braunstein. Its aims are reusable platforms and faster research, agentic workflows in engineering, research and core operations, and a path for engineers to turn ideas into live impact in the markets. Claude is one of the technologies that help Optiver pursue it.